**Testing a config change in about 30 seconds**

A run takes 5 minutes in Anthropic's 45-minute agent-configuration competition, in which a Claude Managed Agent drives a local game bot. Before committing to one, a competitor can check a change to the agent's configuration in roughly 30 seconds with a fast decision-probe loop. That loop is `--eval`, part of the Code with Claude workshop "Agent Battle" in `anthropics/cwc-workshops`.